A solo founder's invoicing app has let users sign in through Claude.ai for months, and in mid-January 2026 the sign-ins begin to fail. She has one free afternoon and wants a short list of what to fix.

For MCP (Model Context Protocol) servers whose OAuth authentication stopped working after January 8, 2026, the draft deprecation announcement in the anthropics/claude-ai-mcp repository lists two actions. First, implement Protected Resource Metadata (PRM), updating the server to support the standard OAuth discovery flow defined in the 2025-11-25 MCP Authorization specification at `https://modelcontextprotocol.io/specification/2025-11-25/basic/authorization`. Second, review the authorization server metadata to ensure that the OAuth endpoints are correctly defined and discoverable via PRM. These steps address the change itself: Claude.ai no longer appends the server's path to `/.well-known/oauth-authorization-server` when PRM is unavailable, so a server that depended on that fallback has lost its discovery route.